**Q: My weeks are mostly client meetings. Does Claude for Financial Advisors help only with getting ready, or with what comes afterward too?**

It covers both sides, with one skill for each. Before the meeting, `pre-meeting` prepares a complete client review meeting prep document. You give it a household name or email and a timeframe, which can be whatever the review covers: quarterly, annual or ad hoc. Afterward, `post-meeting` takes a meeting from the meeting-intelligence tool or the CRM, for example Zocks or Wealthbox, and turns it into next-best-action follow-up with no drafting required. Any write back to an external system still needs the advisor's approval in the Claude for Financial Advisors plugin.